**Q: What is "Sealed Safety Data," and who holds it?**

The term comes from Enterprise Frontier Safeguards, a Messages API feature that provides Zero Data Retention (ZDR) to eligible organizations using Claude's most capable models. Sealed Safety Data is the encrypted copies of your prompts and responses, and it is written to storage that you own.

Automated safety monitoring still finds and flags cases. Anthropic Human Review is always off, so your own team reviews them. Through the Safety Cases API, your tools can list Safety Cases, read their flagged messages and send your team's response.

An approved company can also offer Enterprise Frontier Safeguards to its own eligible customers, through Enterprise Frontier Safeguards for customer traffic.